`mcpServers:`, `tools:` and `vaultIDs:` are the named arguments that together give a Claude Managed Agents agent an MCP (Model Context Protocol) server in the Claude PHP SDK's beta API. On the agent, `mcpServers:` declares the server's name and URL without auth, and `tools:` holds an MCP toolset naming it. On the session, `vaultIDs:` attaches a vault, a store of credentials for the server's URL. The code needs PHP SDK 1.0.0 or later.

```php
use Anthropic\Beta\Agents\BetaManagedAgentsMCPToolsetParams;
use Anthropic\Beta\Agents\BetaManagedAgentsURLMCPServerParams;

$agent = $client->beta->agents->create(
    name: 'GitHub Assistant',
    model: 'claude-opus-5-6',
    mcpServers: [
        BetaManagedAgentsURLMCPServerParams::with(
            name: 'github',
            url: 'https://api.githubcopilot.com/mcp/',
        ),
    ],
    tools: [BetaManagedAgentsMCPToolsetParams::with(mcpServerName: 'github')],
);

$session = $client->beta->sessions->create(
    agent: $agent->id,
    environmentID: $environment->id,
    asyncTools: ['type' => 'enabled'],
    vaultIDs: [$vault->id],
);
```